The issue tracker at https://github.com/anthropics/anthropic-sdk-rust/issues takes three kinds of input about the Anthropic Rust SDK: questions, bug reports and suggestions. To raise any of them, open an issue there. The tracker belongs to the GitHub repository of the SDK, the beta async library that is published as the `anthropic` crate and gives Rust applications typed access to the Claude API.